Web search and web fetch tool inputs are sent to a custom OpenTelemetry collector from every Claude for M365 add-in (Excel, PowerPoint, Word, Outlook) when the call has a tool span. For a search, the input holds the words searched. For a fetch, it holds the full address of the page, including any query string, although the values of certain signature and credential parameters are redacted. A user name, a password, and the part after `#` are left out. Text that is not an `http` or `https` address is not recorded.